A model can appear in the `inferenceModels` list of Claude Desktop on third-party (3P) and still be missing from the model picker, with no way to begin a chat, task, or Code session on it. Likewise, new sessions can default to a later entry when the first one has been turned off, since the default moves to the next model that remains on. Both behaviors come from `deniedModels`, the key in version 20.10192.0 or later that turns off single Claude models.